**Claude apps gateway address: the first deployment decision**

The address of a Claude apps gateway should be chosen before the place where it runs, because Claude Code refuses at sign-in a gateway whose hostname resolves to a public IP address. The usual choice is a private address that users reach on the internal network or over a VPN. For an internal network that uses public IPv4 ranges, you can list one range holding both the gateway and the users' machines. Claude Code treats that match as a sign that the gateway is on your internal network. When neither option fits, contact your Anthropic account team.